A database administrator expects her assistant to text her snippets full of quotation marks and backslashes. She has seen scripts break when such text is pasted into a command string, and she wants to know how outgoing texts are built before relying on them.

The iMessage plugin for Claude Code sends outbound messages with `osascript`, which runs this AppleScript:

```
tell application "Messages" to send …
```

Two values have to reach that script: the message text and the chat GUID, the identifier of the conversation. The plugin passes both through argv, the argument list, which avoids escaping problems; its README says "there's no escaping footgun." On her Mac, the first outbound reply also triggers an Automation permission prompt ("Terminal wants to control Messages"), where she clicks OK.